In a monorepo holding both a mobile app and a backend, Ravi has a Claude Code skill of API design conventions. He wants it tied to the backend endpoint files rather than to everything in the repository.

The `paths` field in the `SKILL.md` frontmatter holds glob patterns for the files that activate the skill. Ravi can give them as a comma-separated string or a YAML list, written in the same format as path-specific rules.

```yaml
---
name: api-conventions
description: API design patterns for this codebase
paths:
  - "backend/api/**/*.ts"
---
```

Patterns are relative to his primary working directory, although some cases use Claude's current directory instead. The field works in skills only: a command file in `.claude/commands/` accepts the same frontmatter fields except `name` and `paths`.